**Syntax of `extraKnownMarketplaces` and `enabledPlugins`**

In Claude Code managed settings, each entry under `extraKnownMarketplaces` uses as its key the marketplace's own `name` from its `marketplace.json`. The entry contains a `source` object, and inside it a `source` field gives the type, such as `github`. Entries under `enabledPlugins` take the form `plugin-name@marketplace-name`.

```json
{
  "extraKnownMarketplaces": {
    "your-marketplace": {
      "source": { "source": "github", "repo": "your-org/your-marketplace" },
      "autoUpdate": true
    }
  },
  "enabledPlugins": {
    "code-formatter@your-marketplace": true
  }
}
```